**Following a parent organization's Centralized Management setup**

If an organization's approval of its parent's Centralized Management setup changes, or its administrators get a reminder to approve, Anthropic's Compliance API activity feed (`GET /v1/compliance/activities`) logs `parent_organization_centralized_management_organization_updated`. Starting, abandoning or completing the setup, changing its proposed administrators and force approving the remaining organizations all fall under one type, `parent_organization_centralized_management_setup_updated`. The parent organization's enrollment is logged as `parent_organization_centralized_management_enrolled`, and its unenrollment as `parent_organization_centralized_management_unenrolled`.